Lucia maintains an internal chat bot, and colleagues keep asking it about current news and then asking where the answer came from. The web search server tool on Claude Platform fits: Anthropic runs the search on its servers and returns results with citations. In the Anthropic Python SDK she enables it with the type `web_search_20260209` and the name `web_search`:

```python
import anthropic

client = anthropic.Anthropic()
search_response = client.messages.create(
    model="claude-opus-5",
    max_tokens=1024,
    tools=[{"type": "web_search_20260209", "name": "web_search"}],
    messages=[
        {"role": "user", "content": "What is Anthropic's latest model release? Answer in one sentence."}
    ],
)

for block in search_response.content:
    if block.type == "server_tool_use":
        print(f"Tool call: {block.name} {block.input}")
    elif block.type == "text":
        print(block.text)
```

Running this with `claude-opus-5` prints Claude's tool call, followed by a text answer with the search citations folded in. Lucia should still double-check answers, since being found on the internet does not make a claim true.